Someone whose documents sit in SharePoint or OneDrive, whose mail is in Outlook, and whose discussions happen in Teams may want Claude to find things there, make sense of them, and take action. No particular Claude subscription is needed for this, since Free, Pro, Max, Ultra, Team, and Enterprise all include the feature that does it, the Microsoft 365 connector. SharePoint and Teams require a work or school account, while a personal Microsoft account reaches only Outlook and OneDrive.